"…installation is out of date" is a reply that `@Claude connect` can produce in Slack during Claude Tag setup, in place of the pairing code that links the workspace to a Claude organization. The fix falls to a Slack admin, who either approves the update or reinstalls the Claude app. Once that is done, the admin sends `@Claude connect` a second time to get the code.